Which keys must have signed? A developer at a parcel tracking company needs a function that answers this for her checker of Anthropic's access records, and she would like it to survive key changes.

For the Access Transparency transparency log (beta, Compliance API), the answer comes from Anthropic's Published key fingerprints table. The required keys for a checkpoint, the log's signed commitment to its entries, are those the table lists as signing on the date of the fetch, whatever the served key set contains. Adjust that list three ways:

- Leave out any key whose algorithm your verifier does not support.
- Before February 12, 2027, also leave out the ML-DSA-65 key.
- On the switch date of a planned rotation, require the old ECDSA key or the new one, whichever the checkpoint names.

Her function therefore needs the fetch date and the table's dates as inputs.